A junior engineer who has just joined a research technology team is tracing how files get created in the team's post-earnings agent. He asks a colleague which component is allowed to create or change anything on disk.

For the Earnings Reviewer managed-agent template in Anthropic's `anthropics/financial-services` repository, the answer is `note-writer`. The template labels it the Write-holder: it has the `Read`, `Write` and `Edit` tools, and neither of the other two tiers has `Write` or `Edit`. It has no connectors, so it does not reach FactSet or Daloopa, which are attached read-only to the `model-updater`/Orchestrator tier. It also does not touch untrusted documents. The template counts earnings transcripts and press releases as untrusted and lets only the `transcript-reader` tier handle them.